Stateless containers run the verification job at an agricultural sensor company, while a second copy runs on a long-lived server with a disk. The developer is unsure whether both have to obtain public keys the same way.

They do not. A verifier for the Access Transparency transparency log (beta) on Claude Platform can fetch the key set on every run or hold it locally. The containers can call the Compliance API each time:

```bash
curl --fail-with-body -sS \
  "https://api.anthropic.com/v1/compliance/transparency_log/keys" \
  -H "x-api-key: $ANTHROPIC_COMPLIANCE_ACCESS_KEY" \
  -H "anthropic-version: 2026-10-21"
```

The server can keep its own copy, with one rule. Each checkpoint signature begins with a 4-byte `key_hash` that selects the signing key, and when the verifier meets a `key_hash` that it does not hold, it reads this endpoint again. In either setup, a key missing from Anthropic's published key fingerprints is not legitimate, whatever the endpoint returns.